**Single sign-on (SSO) for Claude: availability**

Single sign-on (SSO) for Claude connects an organization's accounts to the Identity Provider (IdP) that the company already uses to log in to third-party applications, such as Okta or Google Workspace. Anthropic makes SSO available to three kinds of organizations: those on a Claude Team plan, those on a Claude Enterprise plan, and Claude Console organizations. The setup steps cover all three, beginning with a review of prerequisites and followed by domain verification.